**Q: Strange one: after a compaction, the model seemed to lose a tool I'd added mid-run with the TypeScript SDK's tool runner. What happened?**

You may have hit a rare case. Compaction summarizes earlier messages, and a compaction response can come back without `tool_changes` even though the messages it summarized added or removed tools. When that happens, the model goes back to the tools in the `tools` parameter, and the `BetaToolRunner` in the Anthropic TypeScript SDK doesn't detect it.

The fix is manual. If you need the change restored, call `addTools()` or `removeTools()` again after that compaction. Both methods rely on the `inline-tools-2026-09-15` beta, which sends tool changes as messages and must be passed in `betas`.